Which credential is actually in use? A developer of a gardening-advice app asks this after finding leftover environment variables and a saved profile on the same machine. The app calls the Claude API from Python and TypeScript.

In the Python `anthropic` SDK v2 and TypeScript `@anthropic-ai/sdk` v1 (API version `2026-10-21`), a credential passed in code is the only one used, and the client looks for no other in the environment or on disk. With none passed, it uses just the first of these that is set:

1. `ANTHROPIC_API_KEY`
2. `ANTHROPIC_AUTH_TOKEN`
3. the profile that `ANTHROPIC_PROFILE` names
4. the workload identity federation variables
5. the active profile on disk, meaning the one the `active_config` file names, otherwise `default`

When both of the first two are set, the key wins and the client logs a warning once.